**Q: New to sales writing here. My read is that the follow-up example in the Brand Voice plugin is deliberately low-pressure, since it lets the prospect choose what to do next. Is that the intent?**

Yes. In before-after-examples.md, part of Tribe AI's Brand Voice plugin for Claude Cowork, the rewritten follow-up email is annotated as Approachable because it offers two paths without pressure: a call, or self-serve reading of an attached report. Its last sentence reads, "The report is attached if you'd rather dig in yourself first." The annotations also mark it Confident, since sharing proprietary insights positions the sender as an expert. Two tone settings are given, and both are medium. Energy is medium, described as "informative, not pushy", and formality is medium, described as "professional but not stiff". The example is written for a fictional B2B SaaS company.